**`anthropic-beta: mcp-tunnels-2026-06-22`**

`mcp-tunnels-2026-06-22` is the beta header value for the Tunnels REST API at `/v1/tunnels`, part of the MCP tunnels research preview on Claude Platform. It is required on every request, together with the version header and a bearer token exchanged through Workload Identity Federation (WIF):

```
Authorization: Bearer <token>
anthropic-version: 2026-10-21
anthropic-beta: mcp-tunnels-2026-06-22
```

The token and the headers are specific to Claude Platform. A tunnel in Claude Enterprise has its own tunnel credentials.